**Q: My Rust loop calls `retrieve` on a Claude Message Batch back to back with no delay. How do I slow it down to something sensible?**

Add an asynchronous sleep before each `retrieve`. Tokio's timer does the job, and it needs the `time` feature, so run this first:

```
cargo add tokio --features time
```

Then wait 60 seconds per pass, which checks the batch once a minute:

```rust
while batch.processing_status != MessageBatchProcessingStatus::Ended {
    tokio::time::sleep(std::time::Duration::from_secs(60)).await;
    batch = batches.retrieve(&batch.id).await?;
}
```

Here `batches` is the Anthropic Rust SDK handle returned by `client.messages().batches()`, and `batch` is the value returned by `batches.create`. A Message Batch can take up to 24 hours, so the loop may go around many times before the status becomes `Ended`.